Scheduled deployments in Claude Managed Agents (beta header `managed-agents-2026-04-01`) run an agent on a recurring cron schedule, creating a session autonomously at each firing. An organization can have a maximum of 1000 of them. The cap is counted per organization and applies to the number of deployments. An organization that needs a higher number requests it by contacting Anthropic support.